Graduate student Olu studies agent security and assumes that helping with Model Context Protocol (MCP) security work requires an invitation. His time zone also makes live meetings hard to attend.

The MCP Security Interest Group is open to anyone. Olu joins through the `#security-ig` channel on the MCP Contributors Discord, where discussion runs asynchronously between calls. The agenda for each monthly call is assembled in that channel: the facilitators post a call for agenda, and anyone can add topics. Meeting notes are posted to the "Meeting Notes - Security IG" category in GitHub Discussions, which helps when he misses a call. Olu should expect to take part actively, because the group is looking for contributors who engage with proposals and help drive work forward rather than observe.